Only two outcomes need recognizing when you test Claude API authentication from a labeled pod on Azure Kubernetes Service (AKS). A rejected Microsoft Entra token produces a `401` `authentication_error` that says `Authentication failed` and does not give the cause. An accepted one produces a `200` with `expires_in`, counted in seconds, and an `access_token` bearing the `sk-ant-oat01-` prefix. The second result confirms that Workload Identity Federation is configured correctly for the pod's Entra Workload Identity.